# Questions and answers: ways to join a Claude Console organization

**How many ways are there to get into a company's Console organization?**
Three routes are covered here: organization discovery, an email invitation, and an Admin invitation from the Members page.

**Which route does the new user start?**
Organization discovery. The person begins Console sign-up with a business email address, finds the company's existing organization, and asks to join it rather than creating a personal account. Depending on how the organization is configured, they are added automatically or their request waits for review. An Admin must have enabled discovery first.

**Who can send an email invitation?**
An Admin may send one, and so may an existing member of the organization.

**Can an Admin add someone directly?**
Yes. An Admin does this from the Members page, at platform.claude.com/settings/members.

**Which email domains can discover the organization?**
Those that an Admin has allowed under **Domains** on the Security page and toggled **Discoverable** on for. The organization owner's domain is put on that list automatically. Personal email domains like Gmail and .edu domains can't be added.

**Does discovery change anything for an organization that uses single sign-on (SSO)?**
No. Discovery is unavailable while SSO is enabled, and the organization keeps its current provisioning settings, just-in-time provisioning included. Enabling discovery requires switching SSO off beforehand.